**Q: I'm adding Zoom's Virtual Agent chat to a website. Does Anthropic's plugin repo have anything for that?**

Yes. Anthropic's knowledge-work-plugins GitHub repository includes a partner-built Zoom plugin, a Claude plugin for planning, building and debugging Zoom integrations. One of its skills, `virtual-agent/web`, is titled "Zoom Virtual Agent SDK - Web" and covers the Zoom Virtual Agent SDK for web embeds.

Its description names four uses: campaign or entry ID chat launch, event-driven controls, user context updates, and CSP-safe deployment, where CSP means Content Security Policy. The skill file is `partner-built/zoom-plugin/skills/virtual-agent/web/SKILL.md`. It links to Zoom's official documentation at https://developers.zoom.us/docs/virtual-agent/web/ and to its own pages on lifecycle and events, campaign and entry patterns, a web reference map, and common issues.